**The three stages of meta-summarization**

Meta-summarization proceeds in three stages. The documents are first broken into smaller, manageable chunks. Each chunk is then processed on its own to produce a chunk summary. Finally, the chunk summaries are combined into a meta-summary of the entire document. This chunking method addresses a common situation in legal summarization with the Claude API: a long document, or many related documents handled at once, surpasses Claude's context window.